**Logging every browser action in one place**

Ingrid wants a log line for each thing her Claude agent does in the browser, and she has been pasting the same logging code into a dozen methods.

A driver for the Anthropic Python SDK's browser toolset can override `execute(context, name, input)` instead. Calling `super().execute(...)` runs code around every call, and skipping `super()` forwards every call to a remote browser.

```py
class MyBrowser(BetaAbstractBrowserToolset20260801):
    def execute(self, context, name, input):
        print(f"browser action: {name}")
        return super().execute(context, name, input)
```

Two consequences matter. `execute` runs after the URL and file policies and the `confirm` callback, so nothing checks an input she changes there. Overriding it also marks every member (each browser action) as served, so the model is offered every member that is on by default. Ingrid turns off those she doesn't serve in `configs`, for example `{"zoom": {"enabled": False}}`.